**What Zoom AI Services Scribe is not for**

Scribe has two stated exclusions in the Scribe Transcription Pipeline use case of the partner-built Zoom plugin for Claude. It should not be used for live in-meeting media stream ingestion, and it should not be used for bot-style participant join and raw recording. The use case redirects each case to another skill in the plugin: `rtms` handles live media streams, and `meeting-sdk/linux` handles visible meeting bots.